Before copying a check command for a Claude Enterprise MCP tunnel, match it to your deployment. With Docker Compose, change into the install's deployment directory first. With Argo CD, `kubectl apply` or Kustomize and no tool-specific steps, borrow the Helm ones. If you chose a different install name, substitute it throughout, because the Helm defaults are the name `mcp-tunnel` and the file `values.yaml`. All of these conventions hold except where an individual step overrides them.